**`fromSession` in a peer origin (TypeScript Agent SDK)**

`fromSession` is an optional string in a `peer` origin, which the TypeScript Agent SDK attaches to messages from another Claude Code agent. It holds the sender's host-openable session ID, set by the sender's host so that your UI can link back to the sending session. The value is sender-asserted, just like `from`. Use it as a navigation target only, and never take it as proof of who sent the message. The field requires Claude Code v2.1.216 or later.

```typescript
{ kind: "peer"; from: string; fromSession?: string } // excerpt of SDKMessageOrigin
```